Hosting changes which Claude models have preserved thinking on Microsoft Foundry. The feature, which decides whether a returned thinking block from a previous turn is usable, comes through the Messages API in both hostings. Hosted on Anthropic, it covers nine models. The other hosting lists four (Claude Haiku 5.5, Sonnet 5.5, Sonnet 5.6, and Opus 5.5) and omits Claude Opus 5.6, Fable 5.2, Fable 5.1, Mythos 5.2, and Mythos 5.1. That smaller set belongs to Microsoft Foundry (hosted on Azure).